Resource types and their arguments are not fixed yet for teams that describe Claude Platform resources in Terraform, because the Anthropic Terraform provider is still a beta and both can change. A team that wants to take on such changes at a time of its own choosing has one step to perform, which is to commit the Terraform lock file along with the configuration.